**Importing a Server Card from just the MCP server's URL**

Knowing the exact address of a Server Card, the JSON description of a remote MCP server, isn't necessary to import one in the MCP Inspector web client, version 2.21.0 or later. A server URL is enough when the card sits at the reserved location. The Inspector first treats the URL as a card and, failing that, makes a single attempt at `<url>/server-card`, reporting in the validation results which URL responded. Type the URL into the **Card URL, MCP server URL, or domain** field under **Add Servers → Import from Server Card…**.